# Onboarding Memo: Who Can Use What in the Claude Managed Agents Beta

Welcome to the team. New hires often ask whether they must apply for something before building on Claude Managed Agents, Anthropic's configurable agent harness for long-running and asynchronous work. The answer depends on which layer of access they mean.

**Layer one: the product.** Managed Agents is in beta for all models on four platforms: the Claude API, Amazon Bedrock, Claude Platform on AWS, and Claude Models on Google Cloud (Anthropic managed). On the three cloud platforms, some features and session behavior differ from the Claude API.

**Layer two: the request.** Bring Claude API credentials or credentials for a cloud platform offering Managed Agents. Either kind is accepted. Each request to a Managed Agents endpoint must also carry a beta header, which by default is:

```http
anthropic-beta: managed-agents-2026-04-01
```

**Layer three: the organization.** A sandbox is where sessions run, either in Anthropic's cloud or self-hosted on your own infrastructure. Both types require an organization without HIPAA readiness enabled. If that setting is on, the organization falls short of the requirements for either type. If it is off, credentials and the header are enough, and nobody files a beta application.

**Layer four: the research preview.** MCP tunnels and dreaming sit inside the beta but are more limited. These two features do involve asking, through the form at https://claude.com/form/claude-managed-agents.